# Server Tool Blocks in the Claude Messages API

The `messages` parameter of `POST /v1/messages` accepts content blocks that record calls to server tools and their results. The call is a `server_tool_use` block. It has an `id` matching `^srvtoolu_[a-zA-Z0-9_]+$`, an `input` object, and a `name` drawn from seven values: `web_search`, `web_fetch`, `code_execution`, `bash_code_execution`, `text_editor_code_execution`, `tool_search_tool_regex` and `tool_search_tool_bm25`.

Results have their own block types. A web search produces a `web_search_tool_result`, whose `tool_use_id` also begins with `srvtoolu_`. On success its `content` is an array of `web_search_result` items. Every item has `encrypted_content`, `title` and `url`, and `page_age` is optional. On failure, `content` is a single `web_search_tool_result_error` object in place of the array.

```json
{"type": "web_search_tool_result", "tool_use_id": "srvtoolu_abc123",
 "content": [{"type": "web_search_result", "title": "Example",
   "url": "https://example.com", "encrypted_content": "..."}]}
```

A web fetch produces a `web_fetch_tool_result`. Here `content` is one object in both outcomes: a `web_fetch_result` or a `web_fetch_tool_result_error`. The successful form wraps the fetched material in a `document` block, gives the fetched `url`, and may add `retrieved_at`, an ISO 8601 timestamp for when the content was retrieved.

```json
{"type": "web_fetch_tool_result", "tool_use_id": "srvtoolu_def456",
 "content": {"type": "web_fetch_result",
   "url": "https://example.com/notes.txt",
   "retrieved_at": "2026-01-15T10:30:00Z",
   "content": {"type": "document",
     "source": {"type": "text", "media_type": "text/plain",
                "data": "Fetched text"}}}}
```

The shapes differ in a way that matters to code that reads them: a successful search holds a list of items, while a successful fetch holds a single result object containing one document.